The nightly job that writes tide-and-surf reports rebuilds its Claude client before each request, because its author worries that the client would keep using a stale identity token after the file on the host is replaced.

That rebuilding is unnecessary with Workload Identity Federation and Idira Secure Workload Access (SWA). Here spiffe-helper writes the JWT-SVID, the workload's short-lived identity token, to a file and replaces it before it expires. The Anthropic Python SDK rereads the file each time it needs a new access token, so one client is enough:

```python
import anthropic

client = anthropic.Anthropic()
```

No arguments are passed. The SDK finds the JWT-SVID through `ANTHROPIC_IDENTITY_TOKEN_FILE` and takes the IDs from `ANTHROPIC_FEDERATION_RULE_ID`, `ANTHROPIC_ORGANIZATION_ID`, `ANTHROPIC_SERVICE_ACCOUNT_ID` and `ANTHROPIC_WORKSPACE_ID`. Any process that can read the token file can call the Claude API as the workload, so only the report job should be able to read it.